**Can my Claude Code runners just connect to the Agent Proxy pod's IP?**

Give them a fixed address instead. Put a Kubernetes Service or an internal load balancer in front of the self-hosted Agent Proxy pod, so that the address runners use stays the same when the pod is replaced. The pod itself should have no public address.

For runners in the same cluster, the example setup uses a `ClusterIP` Service on port 8443. Runners outside the cluster need an internal load balancer in its place. If the Service's IP address goes in the listener certificate or in the runners' hosts entries, create the Service first. Keep it afterward, since a new Service can get a new address.